Suffixes on Amazon Bedrock model IDs for Claude fall into three patterns:

- `-v1:0` ends dated IDs of models before the 4.6 generation on `bedrock-runtime`, as in `anthropic.claude-haiku-4-5-20251001-v1:0`.
- `-v1` ends the ID of Claude Opus 4.6, `anthropic.claude-opus-4-6-v1`, the last Bedrock ID to include it.
- No suffix is used from Claude Sonnet 4.6 onward, as in `anthropic.claude-sonnet-4-6`.

Anthropic dropped the suffix starting with Claude Sonnet 4.6.